**Q: I pay for Claude through my iPhone and just got a gift subscription. How do I apply it?**

You'll have to wait first. Recipients who have an active mobile subscription to Claude, whether on iOS or Android, need to let that mobile subscription end before they can redeem a gift. Once your iPhone subscription has ended, redeem the Claude gift subscription on the web at claude.ai/gift/redeem. Pay attention to the calendar while you wait, because a previously purchased gift expires 365 days after the date it was bought.